**Can you require customer tokens and change your mind later?**

Yes. Requiring each Linked billing customer's own access token for billing can be undone, and while the requirement is in force your operator service account is still useful: requests charged to you go through, and user profiles can still be managed. To let the service account bill linked customers without their tokens again, which is the default behavior, switch off the Claude Console setting that you switched on, **Disable operator-only tokenless authentication**. Claude Platform OAuth, which includes Linked billing, is a Beta Service.